**What are the four Ds in Claude Academy's small business AI training? I remember Delegation and I think one was Data.**

Data isn't one of them. The 4D Framework taught in Claude Academy's "AI Fluency for small businesses" is made up of Delegation, Description, Discernment, and Diligence. Customer data does come up in the resource, but as one of the everyday business tasks that the framework is applied to, alongside research and operations. The resource uses these four parts to help small business owners and staff build practical skills for collaborating with AI.